**Reviewing government systems for vulnerabilities with Opus and Sonnet**

Reviewing government systems, locating cybersecurity vulnerabilities in them, and then fixing those vulnerabilities was the work one public-sector user had been doing with Claude Code as of July 6, 2026. Anthropic's article from that date said the user relied on two Claude model families for the task, Opus and Sonnet. The public body in Anthropic's report was the Government of Alberta.